Sending a file to a managed Model Context Protocol (MCP) server, and keeping the file that comes back, became possible through a change that Anthropic announced on December 16, 2026. The capability covers the HTTP servers among the MCP servers an organization manages: files can go out to them, and files they return can be saved. The product that received it is Claude Desktop on third-party (3P).